Samuel's backup tool has an undocumented recovery mode that relaxes a check when paired with another setting, on purpose. It also has hundreds of settings. He fears a review will misreport the recovery mode or stall on the volume.

The Configuration Interaction Audit, stage 3 of the attack-surface-analysis skill in the Claude Security plugin for Claude Code, tells Claude to pause and ask in both cases. A combination might be a deliberate escape hatch, such as a test, migration or recovery mode: nothing documents the joint effect, but it might still be intended, so Claude asks before reporting it as a finding. When the security-relevant set of options or a single guard exceeds what is exhaustively enumerable, Claude asks which mechanisms to prioritize, by exposure and never alphabetically.